The technical lead of a small analytics consultancy works through Microsoft's AI platform. He has found that the Anthropic model he wants for a client project isn't among those running on Microsoft's cloud, and he wonders whether another route exists.

One does. Microsoft Foundry has an option called hosted on Anthropic, which was previously the Foundry preview. Anthropic's changelog tells customers to choose it in two cases: when they need the full set of Claude API features, or when they need a Claude model that is not on Azure yet.

The reason is the scope of the Azure-hosted offering. At general availability it started with Claude Opus 4.8 and Claude Haiku 4.5 in the Messages API, with core capabilities such as prompt caching and extended thinking. His project needs a different model, so he should select hosted on Anthropic.